**How do I give my agents custom tools in the Claude Cookbook's async multi-agent orchestration recipe? Do I need a separate loop per agent type?**

One Python function runs every agent:

```python
async def run_agent(
    hub: Hub,
    name: str,
    system: str,
    first_user_turn: str,
    tools: list = None,
    extra_dispatch=None,
    max_turns: int = 20,
) -> str:
```

It is a standard tool-use loop over `client.messages.create` with `max_tokens=2048`. The loop handles `send_message` and `wait_for_message` itself against the shared message hub. For other tools, include their definitions in `tools` and map each tool name to an async handler in the `extra_dispatch` dict:

```python
elif block.name in extra_dispatch:
    out = await extra_dispatch[block.name](block)
else:
    out = f"error: no dispatch for {block.name}"
```

A tool with no handler produces that error string as its result. Passing `tools` replaces the default `BASE_TOOLS` list, so keep the two messaging tools in yours.